FOMC dates for Fed meetings head a list of economy-wide catalysts that an analyst's calendar can carry. The same list holds releases of the jobs report, CPI and GDP, decisions by central banks such as the ECB and BOJ, and geopolitical events, provided they have market impact. Anthropic's `catalyst-calendar` skill, in the anthropics/financial-services GitHub repository, files all of these under "Macro Events".